During a code review, Mei looks at the shutdown path of a teammate's Windows meeting recorder and wonders which of the screen share objects the app frees itself and which it leaves alone.

The `cleanup()` function in the Zoom plugin's Windows screen share capture example (anthropics/knowledge-work-plugins) shows the split. It first calls `stopShareCapture()`, which unsubscribes from the share. The renderer, the `IZoomSDKRenderer` object that holds the subscription, is not deleted: its pointer is only set to `nullptr`, and a comment says the renderer will be destroyed when unsubscribed. The two objects the app created with `new`, the renderer delegate and the share event listener, are deleted.

```cpp
void cleanup() {
    stopShareCapture();
    if (g_shareRenderer) {
        // Renderer will be destroyed when unsubscribed
        g_shareRenderer = nullptr;
    }
    delete g_shareDelegate;
    g_shareDelegate = nullptr;
    delete g_shareEventListener;
    g_shareEventListener = nullptr;
}
```